**What turns a chat into a session?**

When Claude first succeeds at editing a file, creating a file, or running a Bash command in a chat on a given UTC day, a session begins and lasts until that day is over. This is how the Claude Enterprise Analytics API counts sessions in Chat and Cowork unified under its new rule of November 20, 2026. Formerly the trigger was a move into a Cowork cloud session, the sandbox in which Claude runs code. Certain file uploads could prompt the move, and the chat kept counting as a session on later days too.